**Q: Can I pull our organization's Claude connectors programmatically? I want to know how they're set up and who touched them.**

Claude Enterprise admins can do this with the Admin API and the Compliance API. Through them, an admin can see how each connector in the organization is configured, who created it, and who last updated it. As of Anthropic's December 9, 2026 announcement, this connector visibility was in beta for Claude Enterprise, and it excluded HIPAA-ready organizations. Anthropic also said that availability of the beta varied by organization.